Nobody at a car-wash booking company remembers who created the Claude API key behind its SMS assistant or when that key runs out. The developer on call wants a Monday script that warns the whole team about keys nearing their end.

The key expiration feature released on July 8, 2026 came with two ways to see an end date approaching. The Admin API's List API Keys reported each key's expiration in the `expires_at` field, so the script can list the keys, compare `expires_at` with today's date, and post a warning.

Anthropic also emailed the key's creator before expiration, under one condition: the key's lifetime had to be at least 7 days. A three-day key falls below that threshold, and the email is addressed to the creator, which is why the script remains useful to everyone else.